**Why a tool search returns five tools by default**

Five matches come back when Claude searches for a tool without saying how many it wants, because the Python loop supplies that fallback while reading the call's input. The search text has no fallback, since the tool's schema marks it as required. This logic appears in the Claude Cookbook's "Tool search with embeddings" recipe of November 24, 2025, where `tool_input` is the input of Claude's `tool_search` call:

```python
query = tool_input["query"]
top_k = tool_input.get("top_k", 5)
tool_references = handle_tool_search(query, top_k)
```

The count parameter is `top_k`, and the function that produces the `tool_reference` blocks is `handle_tool_search`.